**Q: I want to manage skills from a Python script. What does the Anthropic Python SDK offer for creating, reading, listing and removing them?**

The Skills resource, `client.skills`, has a method for each of those four tasks:

```python
skill = client.skills.create(**params)       # POST /v1/skills
skill = client.skills.retrieve(skill_id)     # GET /v1/skills/{skill_id}
page = client.skills.list(**params)          # GET /v1/skills
deleted = client.skills.delete(skill_id)     # DELETE /v1/skills/{skill_id}
```

Creating and retrieving both return a `Skill` object. Listing returns `SyncPageCursor[Skill]`, a page of skills, and deleting returns a `DeletedSkill`. The two methods that target one existing skill, `retrieve` and `delete`, take its ID as `skill_id`, while `create` and `list` take keyword parameters.